# Glossary: four platform features that differ between Claude Opus 4.8 and Claude Fable 5.2

**Advisor tool (beta).** A tool that pairs the model doing the work, called the executor, with a second model that gives advice. A Claude Opus 4.8 executor can use an advisor that answers in plaintext, such as Claude Opus 4.8 itself. A Claude Fable 5.2 executor accepts just two advisors, `claude-fable-5-2` and `claude-mythos-5-2`, and both deliver their advice as an encrypted `advisor_redacted_result` block. The client has no way to read the text inside, so any logging, display or branching that depended on the advice text must be taken out.

**Fast mode.** A mode requested with `speed: "fast"` in Messages API requests and charged at its own fast mode prices. Claude Fable 5.2 supports it and Claude Opus 4.8 does not. Because it is opt-in, a migrated request with no `speed: "fast"` setting stays as it is. A request that carries the setting can run in fast mode on Claude Fable 5.2 and be billed accordingly, so delete `speed` where fast mode is unwanted. In Claude Managed Agents, remove `speed: "fast"`.

**Minimum cacheable prompt length.** The shortest prompt that prompt caching will store. The threshold is 1,024 tokens on Claude Opus 4.8 and 512 tokens on Claude Fable 5.2. A 700-token prompt, for instance, was too short to cache on the older model and can create a cache entry on the newer one with no edit to the code. Prompts close to the threshold deserve a review during migration.

**Priority Tier.** A capacity option that organizations hold as a commitment. Claude Opus 4.8 supports it, and Claude Fable 5.2 doesn't. Traffic moved to `claude-fable-5-2` needs its own capacity plan when the organization has a Priority Tier commitment.